In a monorepo holding dozens of services, a backend developer notices that file searches drag when Claude looks for TypeScript sources. He has been tempted to open Claude Code inside a single subfolder just to keep searches quick.

The relevant tool is Glob, Claude Code's file search by name pattern. Claude Code 2.1.336 (December 3, 2026) made Glob faster in large repositories: when a pattern names a folder, the search is confined to that folder. A pattern like this one looks only inside `src`:

```
src/**/*.ts
```

The speed-up applies to patterns that include a folder name, so he can stay at the repository root and tell Claude which directory holds the files he cares about. Running `claude --version` shows whether he has 2.1.336 or a later release.